**Task Status Notifications and SEP-2322**

Task Status Notifications are an optional part of Model Context Protocol (MCP) Tasks, and the persistent tool workflow in SEP-2322 (Multi Round-Trip Requests, created 2026-02-03) is presented without them. Both the workflow steps and the worked echo tool example have the client learn about status changes by polling `tasks/get`. Leaving the notifications out is not a prohibition: the SEP does not preclude their use. As a Final proposal kept for historical reference, SEP-2322 yields to the current MCP specification on any point that was revised later.